**Structured outputs and `enum` as a prefill replacement**

Structured outputs make a Claude Messages API response follow a schema, and they're the alternative to a prefill when the goal is schema-conforming JSON. A prefill is a developer-written `assistant` message at the end of `messages`; when replacing it, the list ends with a `user` message. Adding an `enum` to the schema restricts a value to a fixed set of options. One exception applies: on Claude 5.5 and earlier models, that restriction doesn't extend to capitalization. The request field for the feature is `output_config.format`.